**Q: I assumed `report.html` from the claude-api skill's eval tooling is a comparison tool that needs at least two variants. Should I make a dummy variant so it renders?**

There is no need for one. A variant is one version of the app under test, and `baseline` is the starting version. When the baseline is the only variant on disk under `.claude/hillclimb/<flow>/`, `report.html` renders as a pure eval viewer. You get a table with per-case results and can click through to the transcripts. The lite report, built by `build-report-lite.mjs`, differs in that last part: it gives you links to the trace files. Build the report on the baseline alone and use it to inspect your cases.